Ana buys steel for a fabrication shop that recently changed systems, and the old purchasing records did not come across. The estimator next to her needs a material cost for a stainless enclosure and asks what the shop actually paid last time. She has no record, only a fresh email from a supplier.

That email is enough for the quote-build skill in the Claude for Manufacturing plugin. The skill normally prices material at the price paid on a named purchase order. When purchase-order history is not available, it prices material from a current supplier quote or from a figure someone supplies, and it gives that price's date. Ana can pass along the supplier's number, and the cost buildup will show both the figure and the date it applies to.